**Splitting customers across Google Cloud projects by EFS status**

A company serving Claude to some customers with Enterprise Frontier Safeguards (EFS, beta) and to others without it can't run both groups through one project. On Claude Models on Google Cloud (Google managed), a request to an EFS-covered model is refused by the EFS-enabled project unless it carries an active user profile, the per-customer record whose ID goes on each request. Customers without EFS, along with the company's own traffic, go to other projects, leaving the EFS project for EFS end customers alone.